**Support queue digest: four EFS tickets and how they were triaged**

These tickets come from a platform running Enterprise Frontier Safeguards (EFS, beta) on Claude Models on Google Cloud (Google managed). Three involve the beta data controls API, which sets an end customer's own key and bucket on that customer's user profile.

**Ticket 1: "Setting the customer's bucket gives 400."**
This is expected for now. The customer has proved that it owns the Google Cloud project holding the bucket, but Anthropic has not yet approved the customer. The call returns a 400 error until both the proof and the approval are complete.

**Ticket 2: "Every data controls call gives 404."**
The credential is correct: these calls take the access token of a user or service account with the admin role in our Anthropic organization. A 404 error from them goes to the Anthropic account team, so the ticket was escalated.

**Ticket 3: "Can we send this customer's requests from any spare project?"**
No. The account team sets up the projects that send Messages API requests for a customer holding its own key and bucket. Such projects carry no EFS bucket and are used for EFS by no other organization, and the project where we saved our bucket is excluded. Otherwise requests might fail, or the customer's data might never get to its bucket.

**Ticket 4: "Setup is stalling inside our perimeter."**
VPC Service Controls can block EFS setup, as can domain-restricted sharing, and either one calls for a talk with the account team before starting. The perimeter has to allow the EFS service accounts. Find them in the Terraform module's `cms-setup/accounts.tf` and in the commands for linking a project and granting access to the key.